# Troubleshooting: a Claude Code cloud session won't start or open

**Symptom.** You try to create or reach a Claude Code cloud session and get an error instead. Match the message to one of four causes.

**The sign-in is the wrong kind.** Cloud sessions work with a claude.ai sign-in and not with a Console sign-in. Two messages say so:

- `Cloud sessions aren't available with this Console sign-in. They need a claude.ai sign-in.`
- `Cloud sessions need a claude.ai sign-in`

Sign in with claude.ai to meet the requirement.

**Your organization's policy is involved.** An organization can switch cloud sessions off, in which case Claude Code prints `Cloud sessions are disabled by your organization's policy`. That differs from the case where the policy itself was out of reach. `Couldn't verify your organization's policy for cloud sessions` means that the check did not succeed, and `Cloud sessions aren't available:` is followed by the reason the policy couldn't be loaded. Read that reason before concluding that the feature was disabled on purpose.

**The current session is restricted.** A session launched with the `--restricted` flag runs in restricted mode and cannot create cloud sessions. The message is `Cloud sessions cannot be created from a --restricted session`. Restricted mode has a second limit: it rejects the `bypassPermissions` permission mode with `Error: bypassPermissions not supported in restricted mode`.

**You tried to fork a cloud session.** The `--fork-session` flag does not work on cloud sessions. Claude Code stops with `--fork-session can't fork a cloud session, so nothing was opened or sent`. As the wording states, no session was opened and no message went out, so anything you meant to send still needs sending.